Claude Desktop on 3P looks for AWS config/credentials in `~/.aws` by default, a default that holds when no bearer token has been configured. The static bearer token for Bedrock has its own key, `inferenceBedrockBearerToken`. To have the app read the files from a different folder, an administrator sets the string key `inferenceBedrockAwsDir`, supported since 1.2581.0 and labeled "AWS config directory" among the Bedrock connection settings.